A farm co-op's manager will let an assistant crunch harvest spreadsheets on one condition: she wants to see each shell command and approve it first. The developer's workaround is a prompt line asking the agent to request a typed "yes." The assistant-ui quickstart for Claude Managed Agents (beta) demonstrates approval built into the interface. In this spreadsheet analyst, every bash command renders an inline Allow/Deny gate in the chat before it runs, so the person decides within the conversation itself. The app is complete and runnable, and it sits at `managed-agents/assistant-ui` in the `anthropics/claude-quickstarts` GitHub repository. Its chat is built from assistant-ui primitives, while a managed session runs the agent loop server-side and executes tools in a sandbox. The co-op's developer can adapt it for harvest data and keep the gate.